Rules on which Model Context Protocol servers are removed from the official registry may be different later on. At present the grounds for removal are illegal content, malware, spam, and non-functioning servers, but the maintainers say they are still learning how best to run the project. For that reason they state that the MCP Registry Moderation Policy, covering the MCP Registry now in preview, might end up changing.